# Briefing for platform administrators: gateways and cloud providers in Claude Code

This briefing covers Claude Code 2.1.121 through 2.1.129 for teams that route traffic through a gateway, Amazon Bedrock or Vertex AI.

**Gateways.** When `ANTHROPIC_BASE_URL` points at an Anthropic-compatible gateway, 2.1.126 let the `/model` picker list the models returned by that gateway's `/v1/models` endpoint. Discovery ran automatically in 2.1.126–2.1.128. Version 2.1.129 made it opt-in, so it must now be switched on:

```bash
export CLAUDE_CODE_ENABLE_GATEWAY_MODEL_DISCOVERY=1
```

**Bedrock.** A service tier can be selected since 2.1.122. The accepted values are `default`, `flex` and `priority`, and the choice travels as the `X-Amzn-Bedrock-Service-Tier` header:

```bash
export ANTHROPIC_BEDROCK_SERVICE_TIER=priority
```

**Vertex AI.** Release 2.1.121 added support for X.509 certificate-based Workload Identity Federation (mTLS ADC).

**Automation and the SDK.** Also in 2.1.121, `CLAUDE_CODE_FORK_SUBAGENT=1` started working in non-interactive sessions, meaning the SDK and `claude -p`. The SDK's `mcp_authenticate` gained `redirectUri`, for custom scheme completion and claude.ai connectors.

**Managed settings.** Organizations that rely on `allowManagedDomainsOnly` or `allowManagedReadPathsOnly` should note a security fix in 2.1.126. Before it, both settings were ignored whenever a managed-settings source of higher priority lacked a `sandbox` block.